**Tool errors and request errors in an async tool loop**

Async tools on the Claude Messages API let an application answer a slow tool call with a `tool_result` whose `status` is `"running"` and deliver the outcome later. The loop that manages these calls meets two kinds of error, and the sample Python loop treats them differently.

A tool error comes from the application's own code. A quick tool may fail while it runs, or a slow tool such as `run_tests` may be unable to start. In both cases the call is answered with a `failed` result, and the loop continues. The sample Python loop already does this. The programs in the tutorial "Build an async tool loop" leave the step to the developer for the developer's own tools.

A request error comes from the call to the API. The sample's protection against it is the client's retry count, raised from the Python SDK's default of 2:

```python
client = anthropic.Anthropic(max_retries=10)
```

Ten attempts buy less time than the number suggests. They usually finish in under a minute, and they take longer if the API says how long to wait. A tool that needs several minutes can therefore still be working when the retries are spent.

The loop ends on a request error in two situations: the last of the 10 retries fails, or the error is one that the SDK doesn't retry. The loop's `finally` block then runs. It stops the work of each running call and ends that call with a `failed` result in `messages`.